**Questions and answers: waiting, refunds and regional reporting in Claude support**

*How quickly does Anthropic's support team respond?*
Response times vary with the plan and with how severe the issue is. Claude support works asynchronously: after a request reaches the team, a specialist investigates and then replies in the conversation where the request was made.

*Will sending the request again move it up?*
It usually does the opposite. A new request about a problem already reported becomes a duplicate, and the duplicate must be triaged again. Someone who has not heard back should write in the existing conversation and keep to one conversation for each issue.

*I pay for Claude but cannot get into my account. Can support cancel my subscription or refund me?*
For paid subscribers with access trouble, the team can process a cancellation, check refund eligibility and help locate login information. All three tasks require the team to validate details about the account and the payment method that was used.

*Is there a contact for users in the EU?*
Yes. Anthropic has a designated single point of contact for EU users under the DSA, and the Claude Help Center gives instructions for finding it.

*What can UK users report?*
Users in the UK can report non-compliance with UK OSA duties. That covers illegal content safety duties, content reporting obligations, freedom of expression and privacy, and use of proactive technology by Anthropic in breach of Anthropic's Terms of Service.

*What about Australia?*
Users in Australia can report non-compliance with the DIS Standard. The Help Center's instructions for them also include information about the role and functions of the eSafety Commissioner.